Research papers in the biological and medical sciences can be posted before they go through peer review, and a paper shared at that stage is called a preprint. Two servers that host such papers are bioRxiv and medRxiv. Claude gets access to both of them through the bioRxiv Connector, which is listed in the Claude marketplace.